**Q: I'm scoping a Zoom Scheduler integration and want a feel for the size of the API. How many endpoints are we talking about, and how are they grouped?**

The Scheduler reference in the partner-built Zoom plugin for Claude lists 21 endpoint operations across 13 path templates, grouped under 9 tags. A tag is the category label under which the inventory files an operation. The counts per tag are:

- analytics: 1
- availability: 5
- Routing Forms: 1
- scheduled events: 5
- schedules: 5
- scheduling links: 1
- shares: 1
- team: 1
- users: 1

Three tags, availability, scheduled events and schedules, hold 15 of the 21 operations. Operations outnumber path templates because several methods can share one path, as GET, PATCH and DELETE do on `/scheduler/schedules/{scheduleId}`.